**Citing Claude Opus 5 materials correctly in an article**

Writers covering Claude Opus 5 often need to back up two kinds of statement: what Anthropic tested and decided about the model, and what system prompt the model uses in Anthropic's own apps. Each kind has its own document, and the two sit on different sites.

| Claim in the draft | Document to cite | Site |
| :---- | :---- | :---- |
| "Claude Opus 5 went through these safety evaluations" | System card | www.anthropic.com |
| "These deployment decisions were made for Claude Opus 5" | System card | www.anthropic.com |
| "On claude.ai, Claude Opus 5 uses this system prompt" | System prompt | platform.claude.com |

The first two rows share one citation. The system card, at https://www.anthropic.com/claude-opus-5-system-card, is the document that covers both the safety evaluations and the deployment decisions for Claude Opus 5, so there is no need to hunt for a separate decisions report.

The third row points to https://platform.claude.com/docs/en/release-notes/system-prompts/overview#claude-opus-5. As the path shows, the system prompt is filed under the Claude Platform release notes, and the `#claude-opus-5` anchor leads to this model's entry.

Scope matters when quoting that prompt. It is published as the system prompt Claude Opus 5 uses on claude.ai and the Claude apps, and the sentence that cites it should name those products. "The system prompt Claude Opus 5 uses in the Claude apps" is accurate wording, while "the system prompt of Claude Opus 5 everywhere" claims more than the page supports.